**Get, Set and Delete RBAC Group Claude Code Managed Settings (Claude beta API)**

Three Claude beta API endpoints act on the Claude Code managed settings of a single RBAC Group. Get retrieves them, Set creates or replaces them, and Delete removes them. Delete has a second effect: it also takes the group out of `rbac_group_order`, the organization's RBAC Group order.

```
GET    /v1/organizations/claude_code/managed_settings/rbac_groups/{rbac_group_id}
POST   /v1/organizations/claude_code/managed_settings/rbac_groups/{rbac_group_id}
DELETE /v1/organizations/claude_code/managed_settings/rbac_groups/{rbac_group_id}
```